A volunteer who maintains a chess-engine project is writing a Java bot that labels new GitHub issues. His first idea is to paste his access token into the server address, so that the bot's definition contains everything it needs.

Claude Managed Agents, a beta feature reached through `client.beta()` in the Anthropic Java SDK, splits these two things. The agent declares an MCP server, an outside tool server, by name and URL and nothing more. Credentials never go on the agent definition. Authentication for that URL is kept in a vault, a store of credentials that a session attaches when it is created.

```java
// On AgentCreateParams.builder(): name and URL only
.addMcpServer(BetaManagedAgentsUrlMcpServerParams.builder()
    .name("github")
    .url("https://api.githubcopilot.com/mcp/")
    .build())

// On SessionCreateParams.builder(): the vault with the credential for that URL
.addVaultId(vault.id())
```

He leaves the address unchanged, puts the token in a vault, and attaches the vault to each session.